Marcus is learning the Claude API and wants a first project: a personal assistant that handles dates and reminders. He starts listing every question a user might ask, reaches forty, and cannot decide what to build first.

A small agent is a better starting point. An agent is Claude with a goal and a set of tools that it combines on its own. The agents example in the Claude Academy course Building with the Claude API uses just three datetime tools:

- `get_current_datetime` gets the current date and time.
- `add_duration_to_datetime` adds time to a given date.
- `set_reminder` creates a reminder for a specific time.

Each tool does one plain job. Marcus does not need a tool per question, because Claude can chain these three to handle requests ranging from telling the time to setting a gym reminder for next Wednesday.